Deleting a Claude chat from a shell takes two values: the chat's ID, held here in `$CLAUDE_CHAT_ID`, and a compliance API key, held in `$ANTHROPIC_COMPLIANCE_API_KEY` and sent in the `Authorization` header as a Bearer token.

```bash
curl https://api.anthropic.com/v1/compliance/apps/chats/$CLAUDE_CHAT_ID \
    -X DELETE \
    -H 'anthropic-version: 2026-10-21' \
    -H "Authorization: Bearer $ANTHROPIC_COMPLIANCE_API_KEY"
```

This curl request calls Delete chat, a compliance endpoint of the Claude API. The chat and its associated messages and files are removed irreversibly.